A product that streams chat replies through the Messages API and also runs Managed Agents sessions has two kinds of refusal to handle when a safety classifier stops Claude's output. The chat side sees `stop_reason` `"refusal"`, with the status Available. The agent side sees a turn end with `session.status_idle`, with the status Beta. Out of the seven platforms that support streaming refusals, just two list that pair of APIs together: the Claude API and Claude Platform on AWS.